Two engineers at a retail company have different sign-in problems with the same old TypeScript service, which calls Claude on Amazon Bedrock. Mateo has been handed a single secret string and wants to authenticate with it. Joanna runs the code in a test setup with no credentials on the machine, and she has been filling in dummy values to satisfy the client.

Anthropic's TypeScript Bedrock SDK, `@anthropic-ai/bedrock-sdk`, addressed each case in a separate release. Version 0.27.0 (2026-04-01) added support for API keys, which is what Mateo holds. Version 0.22.0 (2025-05-15) added `skipAuth` on the Bedrock client, which bypasses local auth requirements and replaces Joanna's dummy values.

Joanna needs 0.22.0 or later and Mateo needs 0.27.0 or later. Since they share one dependency, upgrading to at least 0.27.0 serves both.